**Same button, two results**

Two colleagues test a class-timetable app in Claude. Priya clicks its enlarge button and the timetable opens next to her chat. Tom clicks the same button in another organization and it takes over the whole screen. The developer suspects a bug.

Both results are expected for an MCP App, an interactive interface inside Claude's conversation. A fullscreen request that comes from a click or key press in the app opens the side panel where there is one. That panel keeps the app beside the conversation on web and desktop, and Priya goes on to full screen from it, using an icon button at its top.

The side panel isn't available in every organization or conversation. Where it's missing, as for Tom, the request opens the app full screen if Claude offers that mode.